**I just want to try something quick in a Claude Code cloud session and don't have a repo for it. I heard I can skip choosing one now. Is that so?**

Yes, on an Anthropic-hosted environment. The Claude Code 2.1.318 changelog added a No repository option to cloud sessions. With it, a cloud session on an Anthropic-hosted environment can start without your picking a repository. The condition matters: the entry describes the option for Anthropic-hosted environments and says nothing about self-hosted ones. For your quick experiment, use an Anthropic-hosted environment and choose No repository.